Panther, a cloud security monitoring platform, matched different Claude models to different jobs. Founder Jack Naglieri said in Anthropic's case study that the flexibility to choose smaller models like Haiku for simpler summarization tasks helped Panther optimize costs. For more sophisticated analysis, Panther used Claude 3.5 Sonnet. Naglieri described the combination as providing "the perfect balance of performance and efficiency."